**`/analyze-fx-carry`**

`/analyze-fx-carry` is a command in the LSEG Financial Analytics Plugin, a partner-built plugin kept in the GitHub repository anthropics/financial-services. Its definition is the file `plugins/partner-built/lseg/commands/analyze-fx-carry.md`. The command evaluates foreign exchange (FX) carry trade opportunities for one currency pair. It does this by combining five inputs: spot rates, forward points, the carry term structure, volatility risk and historical price context. The data comes from LSEG's tools for FX pricing, forward curves, volatility surfaces and historical data.